The wage-hour-qa skill of Anthropic's employment-legal plugin (repository anthropics/claude-for-legal) says that some states have daily overtime and double-time rules that federal law does not. For the question "Do we have to pay overtime for X?", it therefore routes Claude to research instead of stating a rule. That research covers federal FLSA overtime plus any state-specific overtime rules, with daily OT, double-time and alternative workweeks named as the ones to look for.